**The `limit` query parameter of List Organization Rate Limits**

`limit` is an optional number that caps how many items `GET /v1/organizations/rate_limits` in the Claude API returns per page. Its minimum is `1` and its maximum is `1000`. Omit it and every remaining matching entry arrives in a single page, with the `next_page` cursor set to `null`.

```
GET /v1/organizations/rate_limits?limit=10
```